Members of a film visual-effects studio have been building their own plugin collections in Claude Enterprise, and the pipeline lead wants to know how many of them pull from GitHub. So far she has been asking around in team chat.

Claude's Plugins API calls these collections marketplaces and can list them. `GET /v1/organizations/plugin_marketplaces` returns the organization's own marketplaces together with members' personal ones, newest first (`created_at` descending). Two filters narrow the list: `owner_type`, which is `organization` or `user`, and `source`. The `limit` parameter accepts 1 to 1,000.

```
GET /v1/organizations/plugin_marketplaces?owner_type=user&source=github&limit=1000
```

The request needs an Enterprise Admin API key with the `read:plugins` scope. The Plugins API serves Claude Enterprise organizations only. Claude Platform (Claude Console) organizations and organizations with HIPAA readiness enabled cannot use it.